**Holding back a drafted message in Cowork**

Claude may draft a message for you on a card in a Cowork project when you aren't ready to send it. You can set the draft aside, and the next message you write carries an instruction to Claude to leave it unsent until you request otherwise. The control for this is **Not now**. It applies when your organization runs Claude Desktop with its own model provider and has the project coordinator turned on.